A site reliability engineer works in a small split pane of his terminal. Claude Code blocked a long shell command earlier, and he opens `/permissions` to approve it. He can't find the review tab under its old name, and once he locates the call, the approval is refused.

Both surprises trace to Claude Code 2.1.314, released October 30, 2026. The `/permissions` review tab was renamed Recently blocked. The tab also began refusing to approve a call that the user can't read in full, and that includes a call the terminal is too short to show. His cramped pane is the cause, so he should make the terminal taller until the whole call is visible and then approve it.

Before leaving the tab, he can check its footer. The same release made the footer say what Esc will do with any rows he has marked.